Append-only conversations are what Claude Opus 5.6 requires of Messages API code. Each time a request carries a thinking block from an earlier response, the Claude API confirms that everything ahead of that block is unchanged: the `system` prompt (`system_` in Ruby, `System` in C# and Go), the `tools` list (`Tools` in C# and Go), and the preceding messages. This comparison is called the prefix check. Under default settings, a mismatch ends the request with a 400 error that describes the block as "bound to a different conversation".